**Q: Our Claude Agent SDK app started with three custom tools and the list keeps growing as each team adds its own. What's the recommended way to handle a big tool catalog?**

Use tool search. It is the Claude Agent SDK feature for scaling to many tools, and it works by loading tools on demand. Custom tools are the functions you define with `@tool` in Python or `tool()` in TypeScript and register through the SDK's in-process MCP server, created with `create_sdk_mcp_server` or `createSdkMcpServer`. When the number of tools in your application gets large, tool search is the option to turn to.